AppFolio Realm-X, a connector in the Claude marketplace, lets Claude take action in AppFolio on a user's behalf. Its listing names four areas where Claude can drive actions: leasing, maintenance, accounting, and communications. The listing presents these actions alongside data analysis, report creation and workflow building as ways of getting work done in AppFolio through Claude.